An operations lead named Tomás wants Claude to work with presentations stored on his computer and with numbers on a public website. He isn't sure how Claude reaches either place, or whether he can quit the app while it reads his files.

In Claude Cowork, the two kinds of sources have separate routes. When Tomás starts a task from the Claude Desktop app, Claude reads his local files through that app while it's open, so he leaves the app running for the file reading. For websites, Claude connects through Claude in Chrome. In a revenue comparison, for example, the Claude Desktop app gives Claude access to the PowerPoint board decks, and Claude in Chrome gives it live economic data from a site like FRED. Claude then combines what it gathered from both into a single deliverable.